Luis is about to ask Claude to compare a company with its rivals, and the spreadsheet has to match the way his team reads peer tables. With Claude for Financial Services Skills, which are in research preview and accessed through a waitlist, a good prompt does two things: it names the skill and it spells out the shape of the output. For the comps analysis Skill, which builds peer benchmarking tables, Luis can write:

```
Build a comps analysis for [a company you know well] with five public peers. Include valuation multiples and operating metrics for each peer, and a short write-up of the peer selection rationale. Please use the comps analysis skill.
```

The prompt fixes the number and type of peers, the contents for each peer, and the write-up. Its last sentence guarantees that Claude uses the Skill, which otherwise triggers automatically when relevant.